To place the cursor over something on a page and leave it unclicked, the Claude Messages API browser toolset offers a move-only action. The destination goes in `target`, typed as `BrowserClickTarget`, and may be a point in the viewport or a reference to an element. Element references such as "ref_7" come from a prior `read_page` or `find` result; they are scoped to the tab that produced them and become stale after navigation or a major re-render. An optional `tab_id` is accepted too. This action is `hover`, with the input type `BrowserHoverInput`.

```json
{
  "target": { "type": "ref", "ref": "ref_7" }
}
```